Suppose checkout has felt slow all morning and an engineer writes in Slack, "@Claude can you investigate?" Claude pulls p99 latency from Datadog, diffs the morning's deploy against main, reproduces the slow query, and starts a pull request with the fix. Reproducing bugs, writing up a decision thread as a doc, and gathering a project's current state are handed over the same way. These jobs go to Claude Tag, Claude's presence in Slack for organizations on Team and Enterprise plans.